Claude Code at Cox Communications had spread well beyond engineering by the time of Anthropic's June 25, 2026 Q&A. Head of AI Eric Pace said the company was "on our way to 2,500 Claude Code users and climbing." More than half of those users were outside engineering, including business staff building their own agents to see what happens in what Pace called the "software for me" era.